Before Claude starts a TouchDesigner build that involves multiple operators, a planning step is meant to come first. During that step the networks are scouted, the operators are decided, positions are allocated and the work is split into phases. In the TouchDesigner plugin listed in the Claude plugin marketplace, the skill that plans builds in this way is named `td-build-planning`.